**Deciding which organization's Claude Tag switch to check**

A direct message with Claude in Slack is checked against the organization of the sender's connected claude.ai account, which can differ from the organization the workspace is connected to. An admin working out which **Enable Claude Tag in Slack** switch matters should therefore read the parenthetical in Claude's reply, since it points to the right Claude organization. That reply starts with "Claude Tag has been turned off for your Claude organization", and people can receive it from a channel mention, a DM, or `@Claude connect`.